**I've been reading `attested_internal: false` as "outsiders were in the meeting." But every calendar-started run has it false. What gives?**

That reading is mistaken. On the Compliance API's `meeting_assistant_started` activity, the boolean `attested_internal` reports whether the member's app stated that everyone in the meeting belongs to the organization. The app makes that statement because the member confirmed it or because the app checked the invitation. False means no such statement was made. The field is always false when `start_path` is `scheduled`, meaning the Claude Meetings assistant joined from the member's calendar, and it is also always false for starts the app sent by itself. For what the invitation said about invitees, check `invite_audience` on the same record.